**Our alert sends every project tags `403` to whoever manages API keys. A teammate says half of those belong to the network team. Who's right?**

Your teammate has a point, though the split depends on your traffic. The Claude Admin API for project tags (beta) returns `403` in two situations, and `error.details.error_code` separates them.

If the code is `ip_not_in_allowed_range`, the request came from an address outside your organization's IP allowlist. The fix is to send it from an allowed address, so this one concerns where the call runs.

If the `403` has no error code, check the Admin API key: it lacks the scope that the request needs. Route that case to the person who handles keys, and route the IP case to whoever controls the sending address.